Carrying configuration into Claude Code by hand is the fallback where feature-flag fetching stays off and `claude import` is unavailable. Create the `CLAUDE.md` files, the skills and commands, and the subagents you want, and register each MCP server with the `claude mcp add` command. Don't list MCP servers in the settings file, since Claude Code doesn't read them from there. The permission mode is the only imported item that belongs in that file, `~/.claude/settings.json`.